**Does a `tool_addition` block only point to a tool by reference, or can I put the whole definition in it?**

It can hold the whole definition. That ability shipped on September 22, 2026, in beta on the Claude API with the `inline-tools-2026-09-15` beta header. Inside a mid-conversation system message, the `tool_addition` block carries the definition in this shape:

```
tool: {"type": "tool_definition", "definition": {...}}
```

For the definition to be an MCP toolset, one header isn't enough. Send the MCP connector's `mcp-client-2026-09-15` beta header as well as `inline-tools-2026-09-15`. Adding and removing tools by reference is also supported, under the same `inline-tools-2026-09-15` header.